**Half our fleet is Kubernetes and half is plain servers. Do we run spiffe-helper the same way everywhere?**

The helper does the same work on both, but you deploy it differently. spiffe-helper fetches a JWT-SVID (SPIRE's signed identity token) from the SPIRE Agent, writes it to a file, and renews it before expiry, so that the workload can authenticate to the Claude API through Workload Identity Federation.

In Kubernetes, it runs as a sidecar container. It shares a memory-backed `emptyDir` volume (`medium: Memory`) with the application container, and that keeps the bearer token off the node's disk.

On virtual machines and bare-metal hosts, it runs as a system service alongside the workload. Point the helper and the workload at one shared directory.